Halfway through enabling 30 days of retention for a prototype Workspace, the Primary Owner of a robotics firm's Claude Console organization pauses at a confirmation dialog. She wants to know what she is agreeing to before she clicks, so that she can tell her co-founder.

The dialog appears when a Claude API organization that uses zero data retention selects "Standard data retention (30-day retention)" for a Workspace on the **Data retention** page and clicks "Save." Accepting it acknowledges that Section F of the **Service Specific Terms** applies to that Workspace and supplements the organization's agreement with Anthropic. Section F is therefore the text for her to read first. She can't skip the step, since data retention turns on for the Workspace only after the terms have been accepted.